**Q: We're on 0.115.0 of the Anthropic TypeScript SDK and want session budgets. I'd also love a cleaner way to detect bash tool timeouts. Is one version bump enough?**

One bump covers both. Version 0.116.0 of the Anthropic TypeScript SDK (2026-08-07) added support for session budgets, and it made the bash tool's timeout and abort errors matchable by class, so your error handling can identify them by their class.

That release also added support for the advisor tool, pinned inference location and skills auto-loading from GitHub. Watch the unit when you set a budget in Claude Managed Agents: the amount is in cents, so "500" means $5 and not $500.